Reaching more people and deciding what their feedback means are treated as separate jobs in the research of one Bay Area community development financial institution. Claude helps with the first, extending the research to many more people. The analysis, and the call about what the feedback actually means, remain with humans on the team. That account was given to Anthropic in June 2026 by Bulbul Gupta, CEO and President of Pacific Community Ventures.